The memory tool on Claude Platform lets Claude store and retrieve information across conversations in a directory of memory files. Developers use it through the Messages API, where its status is Available. The applicable endpoint is `/v1/messages` with the `memory` tool. During a conversation, Claude requests file operations on paths under `/memories`, and the developer's application runs each one and returns the outcome in a `tool_result` block.